# Educator Voice and the Train-the-Trainer Approach

AI Fluency for pK-12 Train the Trainer, a Claude Academy course, rests on one claim: educator voice belongs at the center of decisions about AI. The argument begins with timing. AI is reshaping education right now, and the choices being made today will shape classrooms for years. It continues with proximity, since educators are the people closest to the impact and therefore have to be in the room when those decisions get made. It ends with the nature of teaching, whose relational, human core is work that no algorithm can replicate. This reasoning is the "why" behind everything a facilitator leads with the course's kit.

The course acts on that reasoning by moving an educator from learner to trainer. An educator who has completed the main course, AI Fluency for pK-12 Educators, already holds three things: the 4D Framework, the guardrails, and the judgment to use AI well in their own practice. The Train the Trainer course directs that foundation outward, preparing the educator to facilitate an AI fluency session for colleagues.

The intellectual basis of the course is the AI Fluency Framework. Two professors developed it: Rick Dakan of Ringling College of Art and Design and Joseph Feller of University College Cork.

**Review questions**

1. What reasons does the course give for placing educators at the center of AI decisions?
2. Which course supplies the 4D Framework, guardrails and judgment that a facilitator builds on?
3. Who developed the AI Fluency Framework, and at which institutions?